**Stopping the background command of a `command`-sourced Claude Code plugin**

You may have turned off a marketplace's auto-update, or set `DISABLE_AUTOUPDATER`, and still find a plugin's `command` source executing once in every Claude Code session. That is expected, since neither control governs the per-session background run. What suppresses it, together with the background run for an installed version that is missing from the cache, is the environment variable `CLAUDE_CODE_DISABLE_NONESSENTIAL_TRAFFIC`. Even then, the command executes whenever you install or update the plugin yourself.